**Expecting three calls, receiving two**

Imagine a client that plans to reply once three tool calls have come in, but only two arrive. With async tools in Claude Managed Agents (beta), the third may be held back by the server until the first two are answered. The rule is to answer each call on its own, without waiting for more. Coverage has to be complete as well: all of the agent's custom tools, and all calls that can need confirmation, must be handled.